**Three kinds of traffic, nothing more**

The agent in a greenhouse-monitoring product posts readings to the company's own API, uses tools from an MCP server configured on the agent, and sometimes installs a library. Its developer wants those three paths open and the rest closed.

A Claude Managed Agents cloud environment (beta, header `managed-agents-2026-04-01`), which defines the agent's sandbox, expresses this with `limited` networking. In the Python SDK:

```python
environment = client.beta.environments.create(
    name="api-access",
    config={
        "type": "cloud",
        "networking": {
            "type": "limited",
            "allowed_hosts": ["api.example.com"],
            "allow_mcp_servers": True,
            "allow_package_managers": True,
        },
    },
)
```

`allowed_hosts` names the API host. The two boolean flags allow access in addition to that list: `allow_mcp_servers` covers MCP server endpoints configured on the agent, and `allow_package_managers` covers a set of public package registries and code hosts.